From a shell, fetching your organization's user profiles from the Claude API takes one curl command with two headers: one for the version, `2026-10-21`, and an `Authorization: Bearer` header holding your API key.

```bash
curl https://api.anthropic.com/v1/user_profiles \
    -H 'anthropic-version: 2026-10-21' \
    -H "Authorization: Bearer $ANTHROPIC_API_KEY"
```

Because no query parameters are added, the defaults apply: up to 20 profiles, sorted by `created_at` descending. The operation invoked here is List User Profiles, a beta endpoint.